A parent organization with five Claude Enterprise organizations beneath it needs five requests to see how all of them score on claude.ai Security posture, the page that checks Claude settings against Anthropic's recommended controls. One response never spans several organizations. The requests go to the Security posture results endpoint of the Compliance API, one per organization, and they are authorized by a Compliance Access Key carrying the `read:org_audit` scope or the `read:compliance_org_data` scope.